While reviewing a junior colleague's pull request for a Windows sales-demo app, a team lead notices that the code asks for each guest's video the moment that guest arrives in the session. It looks reasonable, but the timing is wrong.

The Zoom plugin's Windows Video SDK video-rendering example, in Anthropic's knowledge-work-plugins repository, states a critical rule: subscribe to remote users' video in `onUserVideoStatusChanged`, not in `onUserJoin`. The reason is that video may not be ready yet when a user joins. Subscribing here means asking the Zoom Video SDK's Canvas API to render a user's video into an application window. The fix is to move the subscription into the status callback and make it conditional on the video being on:

```cpp
ZoomVideoSDKVideoStatus status = user->GetVideoPipe()->getVideoStatus();
if (status.isOn) {
    // NOW it's safe to subscribe
    SubscribeToUser(user);
}
```

`SubscribeToUser` is a helper method from the same example.